A project administrator is asked what a particular AI agent in Asana is for, who runs it, and what it can reach. The agent's profile page answers these questions. Each Asana agent has one, listing its name and purpose, the people who can use it, its administrators, instructions, skills, integrations, and permissions. Access can also be set deliberately. Arnab Bose, Asana's Chief Product Officer, said in Anthropic's September 29, 2026 article that "Asana is a contained work surface." He explained: "You could choose to grant access to a specific set of projects versus everything, or a specific set of documents, or a combination of documents and apps." An agent can therefore be limited to the projects and files that its job involves.